Ingrid has just started in business development at a packaging manufacturer. Her first assignment is to build a list of prospective customers, called leads in sales work, and get them into the team's contacts. She asks a coworker which tools help with that when the team's outreach software is connected to Claude.

The team uses lemlist, and the lemlist plugin's listing in the Claude marketplace on claude.com says it lets users search leads through natural conversation. Of the ten tools that the listing names, three relate to leads: `lemleads_search`, `get_lemleads_filters` and `push_leads_to_contacts`.

The names line up with the parts of her assignment. `lemleads_search` refers to searching, `get_lemleads_filters` refers to filters, and `push_leads_to_contacts` refers to moving leads into contacts. Ingrid can find all three under Tools at https://claude.com/marketplace/plugins/lemlist.